Jun, a UX researcher, wants to see what Claude has saved about him before starting a new round of interviews. He has also used Claude Duet and expects its working notes to appear in the same list.

Saved Claude memory can be viewed from the settings. In the new memory experience, Jun goes to Settings > Your Claude and selects "Open" next to Claude's memory. With the older Settings layout, the path is Settings > Memory.

His expectation about Claude Duet doesn't hold, though. The memory view doesn't include Claude Duet's working notes. To remove those notes, Jun has to delete his Claude Duet data.

If he spots something to add while viewing memory, the "Tell Claude what to change" box is there for it. He can also read his memory in a chat by asking Claude to write it out verbatim.